Compliance checks are an example of work that everybody in an organization needs to run identically. A Claude Cowork plugin for such work can be published so that it is installed and remains on. Teammates can normally turn off a company-distributed plugin, and this is the exception. The person publishing to the private marketplace, the organization's catalog of approved plugins, sets it by choosing "Required."